**Q: I'm worried plugin suggestions will nag our developers every session. How often does Claude Code repeat them?**

Claude Code limits repeats per plugin. A suggestion can appear as a spinner tip, shown below the spinner while Claude responds, or as a one-line session-start notification when a `cwd` (working directory) signal matches. Three rules apply:

- A given plugin is suggested at most once every three sessions, counting the tip and the notification together.
- The session-start notification stops once the two have shown the plugin a combined total of two times.
- Neither one repeats after the plugin is installed.

The two-time cap ends only the notification. Users or projects can turn off both by setting `spinnerTipsEnabled` to `false`, which doesn't affect the pin in the `/plugin` Discover tab.